**Q: How does a use-case-triage run in the ai-governance-legal plugin end? Does Claude decide what I do next?**

The lawyer decides. The use-case-triage skill in Anthropic's claude-for-legal repository tells Claude to close with a next-steps decision tree, a set of options defined in the `## Outputs` section of CLAUDE.md. There are five default branches: draft the X, escalate, get more facts, watch and wait, and something else. The skill describes them as "a starting point, not a lock-in" and tells Claude to customize the options to what the skill just produced. Its closing instruction is: "The tree is the output; the lawyer picks."